**Three Freedom Forever agents compared**

Freedom Forever, a residential solar installer, uses Claude Agent SDK as its primary agent framework for production workflows. The same unified system files permits on third-party utility and municipality websites, handles permit email in real time, and links to a custom CRM for scheduling, task completion, file analysis and human handoffs. Anthropic's case study profiles three agents in detail.

| | Permit email agent | File validation agent | Sales support agent |
|---|---|---|---|
| Input | Incoming permit emails | Utility bills | Calls and texts |
| Task | Categorize, extract data, act | Validate against internal system requirements | Help with pipeline, company processes and internal systems |
| Reported scale | About 19,000 emails in its first production month | About 1,500 documents | Open to over 10,000 sales representatives |

The email agent has the fullest reported metrics. Freedom Forever said about 71% of emails were fully processed with no human intervention, and that handed-off cases needed far less human work. An execution cost $0.20–$0.35 and finished in about two minutes, which the case study puts at two to five times less than the human equivalent.

The file validation agent faces harder inputs. Meter numbers and past usage often appear in charts, which traditional OCR struggles with, and many uploads are photos of a document held in someone's hand. VP of Product Rob Richardson said the validation rules turned out to have gaps; with web search enabled, the agent filled in missing information and committed what it learned to a knowledge base for future runs.

The sales support agent differs in origin. It previously ran on another framework and was migrated to Claude Agent SDK.